**Spelling reference: tool and session fields across SDK languages**

The SDKs name some fields of Claude Managed Agents on Amazon Bedrock (beta) differently. The table lists four of them, and the notes below say what each one does.

| Field | Java | PHP | C# and Go |
| --- | --- | --- | --- |
| `environment_id` | `environmentId` | `environmentID` | `EnvironmentID` |
| `default_config.permission_policy` | `defaultConfig.permissionPolicy` | `defaultConfig.permissionPolicy` | `DefaultConfig.PermissionPolicy` |
| `permission_policy` | `permissionPolicy` | `permissionPolicy` | `PermissionPolicy` |
| `configs` | `configs` | `configs` | `Configs` |

**`environment_id`** belongs to a session and selects its sandbox, the place where its tools run. Java and PHP differ by one character here: Java ends in `Id` and PHP ends in `ID`.

**`default_config.permission_policy`** shows the policy that a toolset has, meaning the rule that decides whether its calls need approval. The response to creating or updating an agent includes it. Agents made in the Amazon Bedrock console need to be read back, since the console sets its own values and the API's defaults may not be what the agent received.

**`permission_policy`** on a custom tool affects events. Unless at least one custom tool has it set, `agent.custom_tool_use` events arrive without `evaluated_permission` (`evaluatedPermission` in Java and PHP, `EvaluatedPermission` in C# and Go).

**`configs`** holds the agent toolset's entries for individual built-in tools. Web search and web fetch don't exist on Amazon Bedrock, and the list must not mention them. An entry that names either tool produces a 400 error, and that includes an entry whose only purpose is to disable the tool.